A business development lead at a transit-consulting firm is writing an internal note for her team. She already knows that a plugin she is considering for Claude can search, and she wants the exact names of its tools that go beyond searching.

The plugin is Pursuit, listed in the Claude marketplace for teams selling to the public sector. Among its 24 tools, three of the names that refer to research are `run-research`, `research-column` and `list-entity-research`. Four others are `preview-signals`, `run-play`, `radar-action` and `create-worksheet`.

"Signals" is a word Pursuit also uses in describing itself: it says it surfaces buying signals to go-to-market (GTM) teams and routes opportunities into their workflows. The marketplace listing shows these seven tools as names with no explanation of what each does, so her note can record the names exactly as written.